**Oncall work with @Claude in Slack**

Teams that want @Claude (Claude Tag) to help with oncall duty in Slack have a plugin built for that purpose. Its scope starts with triaging alerts and investigating incidents, and it extends to sitreps (situation reports), postmortems and the handoff of a rotation. This plugin is called claude-tag-oncall, and Anthropic lists it in the claude-tag-plugins repository.